**A shared corporate form behind a model choice**

Both the customer and the AI provider being public benefit corporations was the second of two reasons a recruiting company gave for picking Claude. The company, whose aim is a more meritocratic job market, saw Anthropic as a natural partner. Its CEO, Brett Waikart, described the pairing as "human-centric hiring" on his side and "human-centric AI" on Anthropic's. That company is Skillfully, profiled in an Anthropic Claude Platform case study.